Setting up Zoom Phone can mean creating, updating or deleting phone sites and their settings, and managing common areas with their pin codes and activation codes. It can also mean managing Zoom Rooms under a Zoom Phone license, for instance with "Update a Zoom Room under Zoom Phone license" or by assigning calling plans to a room. The Zoom plugin for Claude, in the anthropics/knowledge-work-plugins repository, associates the APIs for this work with the classic OAuth scope `phone:write:admin`.